Picking up a conversation where you left it is possible in Claude Duet (research preview) because your main thread stays in a single place. A quick reply and a weeklong project both start in that one ongoing thread, and Claude Duet also messages you there. In the phone app, you find the thread under the Chat tab at the bottom of the screen.